Messages in the Claude API hold arrays of content blocks, including `text`, `image`, `tool_use` and `tool_result` blocks. The role decides what goes where. A `user` message includes content from the client along with `tool_result` blocks, which report what a tool returned. An `assistant` message holds AI-generated content along with `tool_use` blocks, which are Claude's requests to run a tool.